**Q: Any way to validate a Claude apps gateway config without booting the gateway?**

Use the config check that Claude Code 2.1.334 added on December 1, 2026:

```
claude gateway --config <file> --check config
```

Replace `<file>` with the path to your gateway config file. The command checks that file without starting the gateway, so you can test an edit before you put it into service. The same release also changed what happens on a real start: the gateway was made to report a bad managed policy before it connects to Postgres. From 2.1.334, then, a policy mistake surfaces ahead of the database connection, and a config file can be checked with no start at all.